# Design note: storing identifiers from Compliance API activities

A store that indexes the Claude Compliance API's activity feed (`GET /v1/compliance/activities`) has to hold several kinds of tagged ID. This note sets out how four activity types map to columns.

**Drive integrations.** The activity `claude_gdrive_integration_created` marks a Google Drive integration being enabled for the organization. Its `integration_id`, of the form `claude_sync_source_01HX...`, is required and suits a non-null column. The `folder_id` of the connected Drive folder is reported only when known, so that column allows nulls. The optional `attestations` array holds objects and is kept separately from the scalar columns.

**Members.** One `group_member_added` activity can cover several members of the group in `group_id`, so the optional `member_ids` array expands into child rows. The child column is named `member_id` instead of `user_id`, because an added service account appears under its own `svac_...` ID.

Rows from `group_member_removed` use the same layout, with user IDs or, for a removed service account, `svac_...` IDs. One exception affects interpretation: a requested member that was not in the group is listed as a user ID. A removal row therefore does not prove that the member belonged to the group beforehand.

**Projects.** The activity `group_project_shares_revoked` reports a bulk revocation of an RBAC (role-based access control) group's project shares within one organization. It requires `group_id` and `revoked_count`, the number of distinct projects whose share with that group was revoked. The projects' tagged IDs arrive in `claude_project_ids`, which is optional. The store keeps `revoked_count` as delivered and does not derive it from child rows, since the array may be absent.